`evaluatedPermission === 'ask'` marks the spot in a PHP stream loop where a paused Claude Managed Agents tool call gets its answer: inside the `foreach`, at the tool-use event itself. A `session.status_idle` event whose stop reason is `requires_action` triggers no confirmation, and the loop reads on. The code uses the beta SDK, 1.0.0+, and a developer-written `approve()` that denies when unattended.

```php
foreach ($stream as $event) {
    if (in_array($event->type, ['agent.tool_use', 'agent.mcp_tool_use'], true)
        && $event->evaluatedPermission === 'ask') {
        $client->beta->sessions->events->send($session->id, events: [
            ManagedAgentsUserToolConfirmationEventParams::with(
                result: approve($event) ? 'allow' : 'deny',
                toolUseID: $event->id,
            ),
        ]);
    }
    if ($event->type === 'session.status_idle' && $event->stopReason->type !== 'requires_action') {
        break;
    }
    if ($event->type === 'session.status_terminated') {
        break;
    }
}
```